**Moving cache logging over to a streaming integration**

An application records prompt cache reads, cache writes and uncached tokens from each Claude API call, and then switches to streaming. Before the switch, it took `cache_read_input_tokens`, `cache_creation_input_tokens` and `input_tokens` from `usage` in the complete response, which is where non-streamed calls report them. Once responses stream as a series of events, the code has to pick up these values from a particular one: the `message_start` event.